A string like `All 42 tests passed.` gets wrapped before it reaches a Claude Managed Agents session as custom tool output. The PHP code puts the text into a content block, places that block in an array, and assigns the array to `'content'` inside a `user.custom_tool_result` event. The event then travels through the beta method `$client->beta->sessions->events->send()`.

```php
$blocks = [['type' => 'text', 'text' => 'All 42 tests passed.']];

$client->beta->sessions->events->send(
    $session->id,
    events: [
        [
            'type' => 'user.custom_tool_result',
            'customToolUseID' => $event->id, // the agent.custom_tool_use event
            'content' => $blocks,
        ],
    ],
);
```

Two permission rules come first. If the request's `evaluated_permission` reads `ask`, confirm it and only then run the tool; if it reads `deny`, return nothing.